**`getLiveTranscriptionClient()`, `getLiveStreamClient()` and `getSubsessionClient()`**

These getters belong to `client`, the `VideoClient` singleton of the Zoom Video SDK for Web, and each returns a feature client. In the Zoom plugin's "Singleton Hierarchy: Navigation Guide", the transcription client has four methods, the live stream client two and the subsession client five. `getSubsessionList()` returns `Subsession[]`, and the remaining methods return `ExecutedResult`.

```
getLiveTranscriptionClient() → LiveTranscriptionClient
  startLiveTranscription(), stopLiveTranscription(),
  enableReceivingCaption(enable), setSpokenLanguage(language)
getLiveStreamClient() → LiveStreamClient
  startLiveStream(url, key), stopLiveStream()
getSubsessionClient() → SubsessionClient
  createSubsessions(names), openSubsessions(rooms),
  closeAllSubsessions(), broadcast(message), getSubsessionList()
```